"If so much is figured out beforehand, what is left to think about while a traveler is clicking through flights?" a front-end engineer at an airline asks. In Netomi's Agentic Digital Experience (ADX) product, the work during a visit falls to the stream-based agentic runtime, the component that keeps interpreting what the customer is doing, which elements are on screen, and how they relate. According to Netomi Founder and CEO Puneet Mehta, this runtime draws on prepared work as customers browse and saves live reasoning for what is actually changing. The prepared work comes from primed reasoning, in which models work through much of a brand's complexity in advance and the conclusions are kept in Netomi's digital world model. Mehta says this design avoids working through a brand's entire business context every time something changes.